A product architect at an independent software firm wants to build an AI experience of his own on top of Salesforce's platform, delivered somewhere other than the usual screens. He asks what exposes the platform for that purpose and which model is favored for it.

The piece he is looking for is Headless Toolkit. According to Anthropic's Salesforce case study, it exposes the full capabilities of the Salesforce platform so humans and agents can build, act, and deliver experiences on any surface.

The model question is answered by Claudeforce, the August 2026 deepening of the Salesforce and Anthropic partnership that brings Salesforce's data, workflows, business logic, and governance directly into Claude. The case study says Claudeforce positions Claude as the preferred model for third-party AI experiences built on Headless Toolkit, the category his project falls into.